Reads, in the rate limits of the Claude Tag API, means every `GET` request. The API is in beta, is available only to Claude Enterprise organizations, and manages Claude Tag in Slack. Each organization has one budget for reads. It allows a burst of 120 requests and then refills at a steady 2 requests per second. A `GET` sent when that budget is used up receives `429 Too Many Requests`. `POST` and `DELETE` requests are counted against a different budget.